**Reply to a developer: getting field-survey material into the code execution sandbox**

You asked whether Claude's code execution tool, the server-side Claude API tool that runs code in a sandboxed container, can work on your bird-survey material, and whether the script could pull it from your site by URL.

Fetching by URL from inside the container is out. The sandbox is fully isolated from the internet, so code running there cannot download your files, and for the same reason it cannot install a missing package. Upload the files instead, and check them against the supported types:

| What you have | Category | Supported for upload |
| --- | --- | --- |
| Sighting tables and sensor exports | Data | CSV, Excel (.xlsx and .xls), JSON, XML |
| Camera-trap pictures | Images | JPEG, PNG, GIF, WebP |
| Field notes and helper scripts | Text | .txt, .md, .py, .js and similar |

Your XML sensor exports and your older .xls sheets are both covered. So are the WebP pictures from the newer cameras. For pictures stored in any other format, convert them to one of the four image types before uploading.

Size is the next thing to check. A container has 5 GiB of disk, 5 GiB of RAM and 1 CPU. A full season of pictures may exceed the disk, so consider splitting the work by site or by month, and leave room for the files that the analysis writes.

You also asked whether each follow-up question starts from nothing. It doesn't have to. Containers persist for 30 days and can be reused across requests: take `container.id` from a response and send it as `container` on later requests to keep working with the same files.